**List of MCP project roles?**

SEP-2148, "MCP Contributor Ladder" (created 2026-01-15, Final, preserved as a historical record), defines six roles for the Model Context Protocol project:

1. **Contributor:** anyone who contributes to MCP.
2. **Member:** an established, active contributor.
3. **Maintainer:** an area steward with operational responsibility.
4. **Core Maintainer:** technical leadership and protocol stewardship.
5. **Lead Maintainer:** the ultimate project authority, reserved for project founders.
6. **Community Moderator:** code of conduct enforcement and community health.

The first five rise in authority from Contributor to Lead Maintainer. Community Moderator is a parallel track that requires Member status plus an appointment.